**`review_due`, `setting_changed` and `check_passing`**

These three `state` values in the Claude Compliance API security posture response say that a control's attestation is not in effect, and why.

- `review_due`: the end date has come.
- `setting_changed`: the check fails on a value other than the one whose risk was accepted, or the accepted risk was already recorded as ended.
- `check_passing`: the check passes, so there is no risk to accept.

An attestation has a single `state`. If more than one reason applies, the response gives the first match in this order: `check_passing`, `setting_changed`, `review_due`.